**Error handling additions in the Anthropic SDK for Rust 0.2.0**

`organization_mcp_servers_disabled` and `organization_media_urls_disabled` are error codes that the Anthropic SDK for Rust added in version 0.2.0, released on 2026-12-16. The client's error handling changed in two more ways in that version: `ConfigError` gained a `downcast_ref` method, and the text of an API error began showing the error type and details.